Holding a non-exclusive license to someone else's work is typically not enough to send a DMCA takedown over that work. A sender should either be the outright owner or have an exclusive license with takedown authority. That caution appears in the ownership question that Claude puts to the user at the start of send mode, before any §512(c)(3) notice is drafted, in the takedown skill of the ip-legal plugin in Anthropic's claude-for-legal repository.